The Revnu connector, which lets Claude delegate go-to-market work to the Revnu AI growth agent, lists eight review tools: `review_answer`, `review_dismiss`, `review_get`, `review_list`, `review_request_changes`, `review_search`, `review_send` and `review_snooze`. Revnu places anything to publish, post, launch or send in a review queue, and the user approves each item there in the Revnu app inside Claude.